Before publishing a Claude Code plugin for a student coding club, Mateo has to decide how his bash script will read its config. He cannot be sure what tools the members have installed, and most of his options are single words or numbers.

The plugin-settings parsing guide in the plugin-dev toolkit (anthropics/claude-plugins-official) weighs two ways to read the YAML frontmatter of `.claude/plugin-name.local.md`. The tool `yq` provides proper YAML parsing, handles complex structures and has better list and object support. Against that, it must be installed, it is an additional dependency, and it may not be available on all systems. The guide's recommendation reads: "Use sed/grep for simple fields, yq for complex structures." Mateo's simple fields fit the first form below, where `FRONTMATTER` holds the block between the `---` lines.

```bash
MODE=$(echo "$FRONTMATTER" | grep '^mode:' | sed 's/mode: *//')
LIST=$(echo "$FRONTMATTER" | yq -o json '.list_field')
```